Several supporting files surround the agent in the archived riv2025-long-horizon-coding-agent-demo. `src/github_integration.py` wraps the GitHub API: it posts comments, manages labels, uploads screenshots, and creates or updates issues. `src/git_operations.py` holds commit and push logic, including periodic commits to the `agent-runtime` branch. `src/cloudwatch_metrics.py` provides heartbeat metrics for health monitoring. `infrastructure/lib/claude-code-stack.ts` is the CDK stack that defines ECR, S3 buckets, CloudFront distributions and IAM roles. The `Makefile` contains all management commands, including `launch`, `reset`, `deploy-infra` and `show-config`.